**Writing a runbook for our on-call folks. Is there one paste-able block that upgrades a Helm-installed Claude Enterprise MCP tunnel and shows the result?**

Yes. After editing `values.yaml`, run three commands joined with `&&`:

```bash
helm upgrade mcp-tunnel \
  oci://us-docker.pkg.dev/anthropic-public-registry/charts/tunnel:<chart-version>@<chart-digest> \
  -n mcp-tunnel \
  -f values.yaml &&
  kubectl -n mcp-tunnel rollout status deployment/mcp-tunnel &&
  kubectl -n mcp-tunnel get pods -l app.kubernetes.io/component=gateway
```

The first deploys the edit using your recorded chart version and digest, the second follows the rollout, and the third lists the pods. Your runbook should say to pass the complete file and avoid `--reuse-values`, which can keep a deleted route. It should also warn that `networkPolicy` edits, including the egress policy, hit running pods immediately and need checking beforehand. Replace `mcp-tunnel` if the install uses another name.